**Setting ultracode from the Agent SDK**

*My app drives Claude Code through the Agent SDK. Is ultracode limited to settings files and slash commands, or can the host pass it in?*

The host can pass it. An Agent SDK `apply_flag_settings` control request accepts the `ultracode` settings key, the Boolean that you would otherwise put in a Claude Code settings file as `"ultracode": true`.

With ultracode on, Claude plans a workflow for each substantive task without waiting to be asked. It does so only when dynamic workflows are enabled for you and the model supports `xhigh` effort. In Claude Code v2.1.284 or later, the key doesn't alter the session's effort level, which comes from `effortLevel`, `modelSettings` and other effort sources.